Plain questions to a wedding-planning chatbot still get answers, but any request that involves the vendor-calendar server now fails. The developer has rotated the server's token twice, and the log keeps showing `organization_mcp_servers_disabled`.

That error code points to an organization setting. It appears when a Messages API request includes `mcp_servers`, the parameter of the beta MCP connector that links Claude to remote Model Context Protocol (MCP) servers, while **Allow access to the MCP connector** is turned off for the organization.

An organization admin controls the setting on the **Capabilities** page of the Claude Console. It is on by default and exists only on the Claude API, Claude Platform on AWS, and Claude Models on Google Cloud (Anthropic managed). The developer can ask the admin to turn it back on and allow up to an hour for the change, or run an MCP client with the Anthropic SDK's client-side MCP helpers, which the setting doesn't affect.